**A long conversation using the MCP connector suddenly returned a 400 about thinking blocks. I didn't change my code. Could the server be involved?**

It could. The MCP connector (beta) lets the Messages API use tools from remote Model Context Protocol servers, and those servers can change their tools whenever they like. If the tool list isn't pinned and it changes during the conversation, the next request can fail the prefix check on thinking blocks, and the API answers with a 400 error.

Pinning prevents a server's change from altering what Claude receives mid-conversation. It needs the `mcp-client-2026-09-15` or `mcp-client-2026-11-21` beta header. With either, the API records each server's list in an `mcp_tool_listing` response block, and you can copy that block's `tools` into the `tools` field of the server's `mcp_toolset`.